**What does "deploy the new key" concretely involve when moving a Claude integration off a workspace key?**

It means replacing the old secret with the new personal or service account key in every place the integration reads it. The two usual places are the `ANTHROPIC_API_KEY` environment variable and an entry in a secrets manager. In the Python SDK, they correspond to these two client setups:

```python
client = Anthropic()  # reads ANTHROPIC_API_KEY
# Or pass a key that you load from a secrets manager:
# client = Anthropic(api_key=key_from_your_secrets_manager)
```

Update the variable for the first form and the secrets manager entry for the second. If the new key is scoped to the organization, deployment also includes sending the `anthropic-workspace-id` header on each Claude API request. Keep the new key out of source control, client-side code, and prompts.